# Troubleshooting: Claude Code policy from the admin console reaches only some developers

**Symptom.** An administrator sets Claude Code policy in the claude.ai admin console. Developers who sign in through claude.ai receive it, while colleagues who use Claude Code through Amazon Bedrock do not.

**Background.** Policy delivered remotely is called server-managed settings. Claude Code fetches these settings at startup and refreshes them hourly during a session, and there is no endpoint infrastructure to deploy.

**Check the timing first.** If a claude.ai user is missing only a very recent change, the running session may not have reached its hourly refresh yet.

**Then check the provider.** Delivery through the claude.ai admin console requires a Claude for Teams or Enterprise plan. A deployment on Amazon Bedrock, Google Cloud's Agent Platform, or Microsoft Foundry needs another route.

**Fix A: run a gateway.** Deployments on those three cloud providers can get the same remote delivery by running a self-hosted Claude apps gateway, which delivers server-managed settings for gateway sign-ins.

**Fix B: deliver policy on the device.** The same deployments can instead use a file-based mechanism (`managed-settings.json`) or an OS-level one, which is a plist on macOS or the registry on Windows.

**Prevention.** Any organization that mixes API providers should configure two things from the start: server-managed settings for its claude.ai users, and a file-based or plist/registry fallback so that everyone else still receives managed policy.